**`domain_rules` and the merchant guardrail tuples**

`domain_rules` holds a domain's own conduct rules for a shopping agent, one prompt bullet per rule. The travel, telecom, and entertainment examples in anthropics/commerce-agents set it. For a merchant agent, the commerce-builder plugin's `/scaffold-commerce-agent` command instead extends three guardrail tuples:

```
protected_fields
price_bearing_fields
listing_update_blocked_fields
```

The command attaches a warning to these: assigning a tuple replaces the defaults.